**Tool definitions carry no async marker**

A tool definition on the Claude API contains nothing that marks the tool as async. Your application decides call by call, and it makes a call async by answering with a running result (`"status": "running"`). Possible policies include:

- Answer every call of a slow tool this way.
- Do it only when the tool hasn't finished after a few seconds.
- Let Claude choose through a tool input you define, such as `run_in_background`.

Async tools need a model that supports them, and only calls to custom tools qualify.